A sign-in connection is the link between a person and your app that is created when a sign-in with Claude (in beta) includes the `offline_access` scope. One revocation request can end it along with every access token and refresh token that belongs to it. In that request, send either the connection's newest refresh token or the access token issued alongside it. Older tokens, from before the person's most recent sign-in with `offline_access`, leave the connection in place.